**Q: Two bits of our code touch `httpx` around the Claude Python SDK: a hand-built `Timeout` object and a tracing library. What does each need for v1.0?**

They need different fixes, because Python SDK v1.0 (August 20, 2026) replaced `httpx` with the API-compatible fork `httpx2`.

The `Timeout` had to be constructed from `httpx2`. The same rule applied to a custom `http_client` and to transport objects passed to the SDK. The `DefaultHttpxClient` helpers were the exception: they did not change, so code that uses them can stay as written.

For the tracing library, check whether it works by patching `httpx`. If it does, make this call when your application starts:

```python
import httpx2

httpx2.alias_httpx()
```

Mocking libraries that patch `httpx` needed the same startup call.